The `claude-api` skill, Anthropic's Agent Skill for building with the Claude API, can be installed as a Claude Code plugin. One way is to let Claude Code do the work by giving it this request:

```text
Install the claude-api plugin from the anthropics/skills plugin marketplace
```

The manual alternative takes two commands, `/plugin marketplace add anthropics/skills` first and `/plugin install claude-api@anthropic-agent-skills` second.